Retrying a failed code restore in Claude Code helps in one case and not in the other. Suppose you picked **Restore code** and something like file permissions stopped Claude Code from writing or deleting a file: remove the obstacle, and another attempt is the right step. Suppose instead the backups no longer exist: repeating the attempt gives the same failure, which leaves version control or asking Claude to reverse its own edits. Both situations show up as the `No files were restored` error from `/rewind`.